`external_key.failed` reports a continuing refusal. Anthropic sends this organization webhook event (beta, Claude API) when your key management service (KMS) keeps refusing Anthropic's use of a customer-managed encryption key, for example because someone disabled the key or removed Anthropic's access to it. A real refusal is the only trigger, and no test event exists. A KMS outage or timeout isn't a refusal, so in that case you might miss both `external_key.failed` and its counterpart, `external_key.recovered`.